**Q: I've seen a PubMed plugin in the Claude marketplace. What does it actually do?**

The Claude marketplace describes the PubMed plugin as a "PubMed MCP server for searching biomedical literature and research articles." Its stated purpose, then, is search: finding biomedical papers and research articles through PubMed.

The description calls the plugin an MCP server, and the listing shows how that is delivered. The plugin includes a single connector, also named PubMed, which connects to pubmed.mcp.claude.com. The listing has an "Add to Claude" link for adding the plugin, and it carries the Verified developer tier, which means that Anthropic has verified the developer's identity.